**Q: Recording a demo for Claude computer use. Minimum to capture?**

Four things: click events, keyboard input, navigation changes, and a screenshot at each action. That is the minimum recommended in Anthropic's article "Best practices for computer and browser use with Claude" (May 13, 2026) for recording a workflow demonstration, meaning a user performs a task while the system records it so the recording can later be given to Claude as context. Voice narration is optional in this pattern. The screenshot is taken per action, so every recorded step shows the state of the screen when that action happened. Anthropic states that these recommendations apply to the Claude 4.6 family (Opus 4.6, Sonnet 4.6, Haiku 4.5) and Claude Opus 4.7.